A reader of this drug competitive map meets the Bottom line first, then the Main rivals against the asset and the Standard of Care Context. Category sections come next (for example "First-Line Therapies" or "EGFR-mutant"), followed by Adjacent Mechanisms, which covers different targets competing for the same patients. Pipeline, Withdrawn/Failed, Competitive Dynamics, Gaps and Sources complete the order. Above it all sits a title in the pattern `[Asset Name] ([Company]): [Stage] [Mechanism] for [Indication]`. This layout is the template of the asset-comps skill, published in Anthropic's anthropics/life-sciences repository on GitHub.